A freelance programmer building an event tool for a conference organizer needs the server to remember which of the account's many Zoom meetings matter. Zoom webhooks arrive for every meeting in the account, so the server has to keep its own list.

In the Zoom plugin's webhook example (anthropics/knowledge-work-plugins), that list is a JavaScript Set held in memory. When a meeting is fetched, its ID is converted to a string and added:

```javascript
// Track which meetings we care about (use Redis/DB in production)
const trackedMeetings = new Set();

trackedMeetings.add(String(meeting.id));
```

The webhook handler also converts incoming IDs with `String(...)`, so both sides compare the same type. The code's comment carries a warning: the in-memory Set suits the example, and a production service should use Redis or a database instead.